# How to copy part of a tool's output in Claude Code fullscreen rendering

These steps apply to the Claude Code CLI in fullscreen rendering, a research preview enabled with `/tui fullscreen`, where Claude Code rather than the terminal handles text selection.

1. **Reveal the text.** If the tool result is collapsed, click it; the tool call and its result expand together. Only messages that have more to show are clickable.
2. **Select what you need.** Pick the gesture that fits:
   - Click and drag for any span of the conversation.
   - Double-click for a word, a file path, or a URL.
   - Triple-click for a whole line.
   - Click where the text begins, then hold `Shift` and click where it ends, to avoid dragging.
3. **Adjust from the keyboard.** With a selection active, `Shift` plus an arrow key extends it. `Shift+↑` and `Shift+↓` scroll the viewport once the selection touches the top or bottom edge, and `Shift+Home` or `Shift+End` stretches it to the start or end of the current line.
4. **Copy.** A mouse selection reaches the clipboard automatically when you release the button. If you have toggled off Copy on select in `/config`, press `Ctrl+Shift+c` instead. `Cmd+c` also works on terminals that support the kitty keyboard protocol, such as kitty, WezTerm, Ghostty, and iTerm2.

Some terminals do not let `Shift`-click select text. In those, double-click a word, grow the selection with `Shift` and the arrow keys, and press `Ctrl+C` to copy it. This works because `Ctrl+c` copies rather than cancels whenever a selection is active.